**Running an EDR sensor in Claude Cowork**

Claude Desktop installs no EDR sensor package for Claude Cowork unless a policy points to one. A Team or Enterprise administrator provides two strings, neither of which is set by default. The full path of the vendor's signed sensor package on the user's computer goes in `coworkEDRIntegration`, which is in beta. The vendor's ID, written in lowercase, goes in `coworkEDRIntegrationVendor`. The Windows location for the pair is the machine-wide key `HKEY_LOCAL_MACHINE\SOFTWARE\Policies\Claude`.